# Reference card: networking settings for a Claude Managed Agents environment

The sandbox where a Claude Managed Agent's tools run is described by an environment config, and its `networking` choice decides which outside hosts are reachable. State that choice explicitly instead of accepting whatever the API defaults to.

## Choosing the mode

- **`limited`** is the preferred mode. Open only what the job needs.
- **`unrestricted`** is reserved for an agent that must reach hosts nobody can list ahead of time.

## What to open under `limited`

| The agent... | Set on the environment | If it's left out |
|---|---|---|
| installs packages | `allow_package_managers: true` | The job lacks a permission it needs. |
| declares MCP servers | `allow_mcp_servers: true`, or every MCP server domain in `allowed_hosts` | Session creation fails with a 400 that names the blocked hosts. |
| has `web_search` or `web_fetch` enabled | the sites it must reach, in `allowed_hosts` | When `allowed_hosts` lists no hosts, the tools return no page or search result. |

## Applying the table

Take an agent that installs a charting library, reads release notes from two known vendor sites with `web_fetch`, and posts a chart through a Slack MCP server. All of its destinations are known in advance, so `limited` fits. The environment gets `allow_package_managers: true` for the library and both vendor sites in `allowed_hosts`. For Slack there are two valid options: turn on `allow_mcp_servers: true`, or add the MCP server's domain to `allowed_hosts` beside the vendor sites.

The two host-related mistakes show up differently. A blocked MCP server stops the session from being created and the error says which hosts are affected. An empty `allowed_hosts` list shows up as web tools that return nothing.